An agent for a language-learning app's content pipeline changes into a folder, writes a file and then fails to find it on the next step. The developer's handler starts a fresh shell for each command, because he expected Anthropic's servers to remember the current directory.

With the Claude bash tool, session state lives on the client. The application has to maintain the shell session between turns, and it does so by keeping one bash process alive across tool calls. The working directory, environment variables and created files then carry over. This Python list shows commands that depend on a shared session:

```python
commands = [
    "cd /tmp",
    "echo 'Hello' > test.txt",
    "cat test.txt",  # The session is still in /tmp
]
```

His fix is to create the bash process once and send every command from Claude's `tool_use` blocks to that same process.